Threshold compaction has beta status on every platform that offers it. The feature, which makes the API summarize older context automatically at a token threshold, is available on these platforms:

- Claude API
- Amazon Bedrock
- Amazon Bedrock (bedrock-runtime)
- Claude Platform on AWS
- Claude Models on Google Cloud (Anthropic managed)
- Claude Models on Google Cloud (Google managed)
- Microsoft Foundry

Its beta header is `compact-2026-01-12`.